Users of Claude Code, of claude.ai and of their own Claude-powered systems and applications all benefit when field experts help teach Claude a specialized task, because that knowledge is encoded in publicly released Claude models. Such teaching can follow the discovery of a capability gap on a domain-specific task that requires deep subject matter expertise. Anthropic describes this practice of partnering with domain experts in "Making Claude a better electrical engineer," its article on working with Diode Computers.